Text typed by a user is wrapped twice before it reaches a Claude Managed Agents session. It first becomes a block, `{type: "text", text: ...}`, inside a `content` array. That array sits in a `user.message` event, which goes into the `events:` array. The Ruby method that accepts this structure is the beta call `client.beta.sessions.events.send_`; note the trailing underscore. Open the session's event stream before making the call, since the stream delivers only later events.

```ruby
block = {type: "text", text: "Review the auth module"}
message = {type: "user.message", content: [block]}

client.beta.sessions.events.send_(session.id, events: [message])
```